# Tailoring a spreadsheet with Claude: where the effort belongs

A person who wants Claude to build a spreadsheet can spend time on two things: preparing the data and describing the result. The two call for different amounts of effort.

Data preparation can be light. Claude copes with messy and even incomplete records, including dates written in several formats, empty rows, notes left in cells and formatting that changes from one part of the file to another. It organizes the data as part of the job. Records are therefore uploaded as they are, and the useful check beforehand is completeness: making sure all the records have been gathered.

The description is where detail shapes the output. On the functional side, a prompt can name the features it wants. Examples for a finance spreadsheet are filtering and sorting to locate specific invoices, visualizations of trends over time, sparklines (small inline trend charts) and cell comments. A request such as "If you notice nuance in the data, leave cell comments for more context" asks Claude to attach its explanations to the cells concerned.

Appearance can be described in the prompt as well. One dashboard request calls for a "quiet luxury", editorial aesthetic and then spells out its parts: a muted sage green accent, abundant whitespace and restrained typography.

Invoices are only one kind of record that this applies to. Claude can also produce spreadsheet files for expenses or for project tracking, and it applies features that make sense for the situation the user describes.